With parallel tool use, Claude requests several independent tools in one Claude API response, but the time saving depends on the application. The code has to run those calls concurrently instead of looping over them, and it has to send all the tool results back in a single user message, with the results placed before any text. It also must not have disabled parallel calls. One exception applies: tools that have side effects, or that must run in a certain order, may need to remain sequential.